**Any way to rerun my five-item Claude benchmark without pasting it all in again?**

Save it as a skill. In the chat where you built the benchmark, ask Claude to store it as a skill triggered by the phrase "run my benchmark." From then on, typing those words in any chat has Claude answer all five items, grade each answer, and give you a table showing pass or fail along with the reason. This is the approach in Claude Academy's beta course "AI Fluency for Scientists," where the saved benchmark lets you check quickly whether a new model is better at your work.